# Will my hook take effect? A guide for Claude Code plugin authors

Function hooks in Claude Code run in chain order and give each plugin a say on each event. A plugin that a person installs lands in the user tier, between the organization's prepend tier above it and the append tier below it. Some organization settings had never been within such a plugin's reach before function hooks, which is the reason for the sec-default mod. Where sec-default is seated outermost, check your design against these cases.

**If your plugin replaces compaction,** it will not work there. `session.compact` continues past the user tier whole, so your compaction hook does not run and a conversation your plugin answers in place of a compaction is never installed. Your plugin may still ask for a compaction, and the engine makes it.

**If your plugin edits the system prompt's list of sections,** expect no effect. At `prompt.compose` a user-tier plugin can neither remove, reorder nor rewrite sections, alter the facts behind the list, nor substitute its own list. The engine raises the event only when a loaded plugin hooks it, so with sec-default seated the chain runs on every render.

**If your plugin hooks `classic.*` events,** the organization's settings hooks still receive the engine's input, and their answer stands.

**If your plugin hooks collector telemetry,** the hook does not run. A `telemetry.log` record whose `to` is `collector` skips the user tier regardless of who set up the collector or which plugin logged it. This applies equally to an organization's plugin that was left in the `user` tier.